The step-down rule of the model × effort cost walk, an eval-driven search for the cheapest Claude model tier and effort level that meets a quality floor, applies after every pass. A passing cell (tier and effort pair) becomes the incumbent, and the walk moves down a tier into cells projected to cost less. A second pass on a lower tier therefore leads to a probe of the tier below that one. The actual program in a measured ordinary-workload migration never asked that question.